**Mentioning `@Claude` in a channel Claude has stopped reading**

An `@Claude` mention has two effects in a Slack channel that Claude Tag has stopped reading. Claude replies to the message containing the mention, and it starts reading the channel again. This is worth knowing in channels that count on Claude to pick up untagged posts, for example under a saved rule to treat top-level posts as tasks: once Claude has stopped reading such a channel, the mention is the step to take.